`legal-clinic`, `law-student` and `legal-builder-hub` are three plugins in Anthropic's Claude for Legal collection. Supervisors of law school clinics install `legal-clinic` and run `/legal-clinic:cold-start-interview` first. The `law-student` plugin is for law students and likewise opens with its setup interview, `/law-student:cold-start-interview`. The `legal-builder-hub` plugin is listed for legal ops staff and for people looking for skills, and its first command is `/legal-builder-hub:registry-browser`.